Between prompts, firmware engineer Oskar flashes a board and waits fifteen or twenty minutes for hardware tests. He uses Claude Code on Microsoft Foundry and would like cached prompt content to outlast those pauses.

Prompt caching is enabled automatically for Claude Code on Microsoft Foundry, so nothing needs switching on. Its default TTL (time to live, how long a cache entry lasts) is 5 minutes, which is shorter than Oskar's test runs. The variable `ENABLE_PROMPT_CACHING_1H` requests a 1-hour TTL instead.

In Bash or Zsh:

```bash
export ENABLE_PROMPT_CACHING_1H=1
```

In PowerShell:

```powershell
$env:ENABLE_PROMPT_CACHING_1H = "1"
```

The longer lifetime has a cost: cache writes with a 1-hour TTL are billed at a higher rate. Oskar should weigh that against how often his gaps exceed 5 minutes.